**What a saved-instructions record looks like, and how to request it**

One member's saved Claude instructions arrive as a `data` item pairing a `user` object with the claude.ai and Cowork values:

```json
{
  "user": {
    "id": "user_01WxYzAbCdEfGhJkMnPqRsTu",
    "email_address": "priya@example.com"
  },
  "conversation_preferences": "Keep answers brief and cite sources.",
  "cowork_global_instructions": null
}
```

Records of this shape come from the Claude Compliance API `user_preferences` endpoint, a beta offering for Claude Enterprise organizations only. This cURL call sends a Compliance Access Key in `x-api-key`:

```bash
curl --fail-with-body -sS \
  "https://api.anthropic.com/v1/compliance/organizations/91012d09-e48b-438e-a489-1bebfd8fa6f9/user_preferences" \
  -H "x-api-key: $ANTHROPIC_COMPLIANCE_ACCESS_KEY" \
  -H "anthropic-version: 2026-10-21"
```